Imagine an identity provider that issues tokens to many services, only one of which is the back end of your app for signing in with Claude (beta). If your match rules are broad enough to fit the other services' tokens, `auth.claude.com` accepts those too, since any matching token from the provider passes. Tighten the rules as far as the back end permits. You express them in the Claude Console as a **Subject pattern** for the `sub` claim or as claim conditions under **Advanced match options**.